Eliminating false positives and security noise is the stated goal of a replay step in one Claude Marketplace security product. After Mythos turns up a vulnerability in a customer's application, the finding is run again in a fresh, isolated environment, and the replay continues until it lands every time. This is done for every finding, according to Chainguard, the company that runs the process.